**Q: Before I try it, can someone walk me through what happens when I run the customize command in the claude-for-legal Product Counsel plugin?**

The `/product-legal:customize` skill in Anthropic's claude-for-legal repository gives Claude six steps to follow:

1. Read the config files that hold your product counsel profile.
2. Show a grouped map of the profile, with a one-line summary of each current value.
3. Ask what you want to change. You can pick a section or describe the change in your own words.
4. Make the change.
5. Write shared-profile changes, such as company name or jurisdictions, to `company-profile.md`.
6. Close with: "Done. Your next output will reflect the change. Anything else? You can run `/product-legal:customize` anytime."